`client.beta.organization.analytics.cost.list` in the Python SDK returns a Claude Enterprise organization's cost rows from the Usage and Cost Analytics API. Grouping by claude.ai project and project tag is in beta. The client reads the Analytics API key from the `ANTHROPIC_API_KEY` environment variable.

```python
import anthropic

client = anthropic.Anthropic()

rows = client.beta.organization.analytics.cost.list(
    starting_at="2026-11-01T00:00:00Z",
    ending_at="2026-12-01T00:00:00Z",
    group_by=["claude_project_id", "tags.claude_project[cost_code]"],
    limit=1000,
)
```

These dates cover November. A different month requires changing both `starting_at` and `ending_at`. Here `cost_code` stands for your own tag key.